The logs of Kwame's gardening advice tool showed match scores such as 0.94, 0.03 and -0.6 beside the passages considered for Claude's prompt. He had assumed that scores ran from zero upward, so the negative number looked like a defect.

Those figures are cosine similarity scores, which the vector database in a retrieval-augmented generation (RAG) pipeline uses to compare the embedding of a question with the stored embeddings of text chunks. An embedding is a list of numbers representing a text. The scores range from -1 to 1:

- Values close to 1 mean the two are very similar.
- Values close to 0 mean they are perpendicular, that is, unrelated.
- Values close to -1 mean they are completely opposite.

A negative score is therefore valid. In Kwame's log, 0.94 marks the strong match, 0.03 marks an unrelated passage, and -0.6 leans toward opposite.